Claude Haiku 4.5 is `claude-haiku-4-5-20251001` on the Claude API, but on Amazon Bedrock (`bedrock-runtime`) its ID is `anthropic.claude-haiku-4-5-20251001-v1:0`. The snapshot date is kept, `anthropic.` is added in front and `-v1:0` is added at the end. A call also needs an inference profile prefix like `us.` or `global.` before that ID. Models earlier than the Claude 4.6 generation share this dated Bedrock pattern:

```text
anthropic.claude-{name}-{major}-{minor}-{YYYYMMDD}-v1:0
```